**Briefing: Static Snapshots, Dynamic Systems and Measurement**

**Document.** "Intuition Pumps for Scientific Problem Ideation" is a reference file in the scientific-problem-selection skill of the Bio-Research plugin, published in Anthropic's knowledge-work-plugins GitHub repository. Its aim is to help scientists generate high-quality research ideas through systematic prompts, named "intuition pumps", and through the identification of common ideation traps.

**The pump.** Intuition Pump #4 is called "Static vs. Dynamic Understanding". It claims that biologists understand "parts lists" but rarely understand dynamic processes. Its key insight is that most observations capture a single timepoint and a single perturbation, even though biological systems are dynamic. The document compares such systems to humans flowing through Grand Central Station and to money moving through financial systems.

**Example projects.** The pump lists three:
- One is to understand growth factor signaling as well as we understand turning a key in a car engine.
- Another is to build time-resolved cell atlases with lineage tracing through entire development.
- The third is to follow metabolite flux through pathways in real time.

**Question for the scientist.** The pump asks, "What dynamic process in your field do we observe as static snapshots? How might you capture the full temporal or spatial dynamics?"

**Related vocabulary.** Because the question concerns how a process is observed, the document's two kinds of Measurement advance are useful terms. Measurement Logic means a novel application of an existing measurement tool, and its example is using tissue clearing to study liver fibrosis. Measurement Technology means a new measurement capability, and its examples are developing tissue-clearing techniques and super-resolution microscopy.